An executive such as Asana's CTO or its Chief Product Officer, Arnab Bose, can learn which engineering work is on track simply by asking Claude. This works through Asana's MCP server, a connection that gives assistants like Claude read access to the planning data. Managers can also use chat to ask why a release has slipped and which tradeoffs would recover it, getting data-based answers on the drivers and the changes to trade. Both depend on cycle data being held together, Anthropic reported on September 29, 2026, in the engineering management product Command by Asana.